CLI sign-in is the Claude API authentication method for code that runs on a developer's own computer. The CLI is the command-line tool invoked as `ant`, and the sign-in starts with one command:

```
ant auth login
```

Anthropic's advice is to pick an authentication method by where the code runs, and a personal machine is the case that CLI sign-in covers. The method also serves developers who write direct HTTP requests: they can obtain an access token through CLI sign-in and send that token to the Claude API.